**Migration memo: the cache setting when a helpdesk bot moves from Claude Haiku 5.5 to Claude Sonnet 5.5**

**Traffic.** Counting the gaps between consecutive requests in the bot's conversations shows that about 2 in 20 last between 5 minutes and an hour. The longest is 20 minutes.

**Today, on Haiku 5.5.** This model follows the rules that apply to any model. One of them says to buy the 1-hour prompt cache once about 1 gap in 20 or more falls in that band and few gaps exceed an hour, so the bot runs at 1 hour. Keep-alive requests, which replay the last request with `max_tokens: 0` to refresh the 5-minute cache, are less attractive here. Haiku 5.5 reads the cache at the standard 0.1x the input price, double the 0.05x of Sonnet 5.5 and Claude Opus 5.5, so by list prices each one costs twice as much relative to input.

**After the move.** A rule that names the model takes precedence over an any-model rule, and Sonnet 5.5 has one that fits: with only 1 or 2 gaps in 20 in the band and none longer than about half an hour, keep the 5-minute cache warm. Anthropic measured that at 8% to 16% below the 1-hour duration at default effort (8% to 13% on Opus 5.5).

**When to revert.** If customers begin pausing more than 5 minutes before every turn, with few pauses over an hour, use 1 hour again. Keep-alive requests then cost a few percent more at 6-minute pauses and over 50% more at 45-minute pauses.

**Rollout.** Set the duration as each conversation begins. Adding a 1-hour turn to a conversation cached at 5 minutes re-wrote the full prompt once in Anthropic's test: $0.80 USD at 100,000 tokens on Opus 5.5, against $0.02 USD of input for a cached turn.